**Our gateway sends easy turns to Claude Haiku 5.5 and hard ones to a different model. To keep things clean, I planned to start each handoff with only the latest message. Good idea?**

No, keep sending the whole history. When a router or fallback moves a conversation between models, the guidance for migrating to Claude Haiku 5.5 is to continue passing the full conversation in your Messages API requests. There is also a caveat to design around: some switches between models drop the conversation's reasoning. Don't assume that earlier thinking survives every handoff. Review each model switch that your gateway can make, including the fallback paths that run only when something fails.